CONNECTORS.md, a file of the Enterprise Search plugin in the anthropics/knowledge-work-plugins repository, describes plugins as tool-agnostic. By this it means that workflows are written in terms of categories, such as chat, email and cloud storage, rather than specific products. The file adds that `.mcp.json` pre-configures specific MCP servers, but that any MCP server in a given category works.